**Q: I'm designing a table for the files Claude produces in chats. Which fields do I get for each one, and which columns must allow nulls?**

The Get chat messages endpoint of Anthropic's Compliance API lists these under each message's `generated_files`, the downloadable files that the assistant created through tool use. Every entry has five fields:

- `id` is a string such as `claude_gen_file_abc123`. Treat the whole value as opaque, because its encoding may change without notice.
- `filename` is the display name.
- `md5` is the lowercase hex MD5, and it is null when no stored hash is available.
- `mime_type` is the MIME type when known, and null otherwise.
- `size_bytes` is the size in bytes, and it is null when the file has expired or the size is not recorded.

Allow nulls for `md5`, `mime_type` and `size_bytes`.